# Questions and answers: the change record in `quote-build`

*What is the change record?*
It is the log that the `quote-build` skill, part of Anthropic's Claude for Manufacturing plugin, has Claude keep each time a quote is revised after a customer's counter.

*What goes into it?*
There are five entries per revision: the revision number and date; the customer's request, in their words; the changes to the quote, listed line by line with old and new values; the reason for the change; and the items that were asked about but left unchanged.

*Does a revision get its own quote reference?*
No. Revision numbers run sequentially on one quote.

*Which entry does the skill consider most important?*
The "why" entry, which gives the reason and not just the delta. The skill's `revisions.md` file pictures somebody six months later trying to explain a lower price. The cause might be a higher quantity, a material price that was re-checked and had fallen, or four points of margin given away to win the job. In the file's words, "Those are three completely different facts and only one of them is repeatable."

*Why write down requests that were turned down, when they changed nothing in the quote?*
The skill expects them to come back. Its example is a customer who asked for 60-day terms and did not get them. That customer will ask again on the next order, and the record lets the estimator enter the conversation already aware of it. Declined concessions are the fifth of the record's five entries.